**The workflow approval card in the Desktop app**

The approval card is how the Desktop app asks you to confirm a Claude Code dynamic workflow, a JavaScript script that Claude writes to orchestrate many subagents in the background. The card shows the name of the workflow, and you approve the run from it. The run's progress view appears in the Background tasks side pane of the Desktop app.